**New to this: my hook deferred a question, the `claude -p` run ended, and my app has the result. How do I get the user's answer back to Claude?**

The answer travels through your hook. After a Claude Code `PreToolUse` hook returns `"defer"`, your calling process reads `deferred_tool_use` from the result, shows the question in its own UI, and waits for the reply. It then resumes the session with the same permission host (such as the MCP tool passed with `--permission-prompt-tool`) that the first run used:

```text
claude -p --resume <session-id>
```

The same tool call triggers `PreToolUse` a second time. This time the hook returns `permissionDecision: "allow"` and puts the answer in `updatedInput`, so the tool executes and Claude carries on.